Claude Opus 4 (`claude-opus-4-20250514`, also called Opus 4.0) retired on June 15, 2026, and Claude Opus 4.1 (`claude-opus-4-1-20250805`) retired on August 5, 2026. Neither is available any longer on the Claude API, and `claude-opus-5-6` is the suggested replacement for both. These dates also cover Claude Platform on AWS, Claude Models on Google Cloud (Anthropic managed) and Microsoft Foundry, while Amazon Bedrock and Google-managed Claude Models on Google Cloud set their own schedules.